"I will forget to run it," a freelance developer tells a colleague who suggests adding a security check to her work with Claude. She moves between four client projects a day and knows that any step depending on her memory gets skipped near a deadline.

The Security Guidance plugin from the Claude plugin marketplace does not depend on her remembering. It runs automatically as a pre-tool hook, a check that fires before Claude's file-editing operation is carried out, and no commands are needed. When Claude attempts to write code containing potentially unsafe patterns, she sees a warning before the edit proceeds. The warning comes with specific remediation advice, meaning a suggestion for how to fix the problem. One example from the plugin's listing is a suggestion to use `execFileNoThrow()` instead of `child_process.exec()` to prevent shell injection.